# Decision guide: which platform for Contextual Retrieval with Claude?

Retrieval Augmented Generation (RAG) gives Claude access to your knowledge bases, code or other documents at answer time, for work such as customer support, internal Q&A, financial and legal analysis, or code generation. Contextual Retrieval improves RAG through Contextual Embeddings: each document chunk receives relevant context before it is embedded, which makes retrieval more accurate. The platform notes below reflect the Claude Cookbook guide "Enhancing RAG with contextual retrieval", dated September 13, 2024.

**You call Claude through Anthropic's first-party API.** Prompt caching was available there when the guide was published. That feature helps manage the cost of this retrieval method and is what makes Contextual Embeddings practical for production use.

**You build on AWS Knowledge Bases.** The method works there with a bit of customization. The AWS team supplied code for a Lambda function that adds context to each document. It is located in `contextual-rag-lambda-function`, and the main code is in `lambda_function.py`. After you deploy the function, select it as a custom chunking option while configuring a Bedrock Knowledge Base.

**You build on GCP Vertex AI APIs.** Contextual Retrieval can be used here too, again with some customization. The guide suggested contacting Anthropic or your AWS or GCP account team for guidance on either cloud.

**Cost weighs on the choice.** On September 13, 2024, prompt caching was described as coming soon to AWS Bedrock and GCP Vertex, so it was not yet available in those partner environments on that date. That statement describes the situation at publication and says nothing about later availability.